**Global entry point (MCP Apps in Claude)**

A global entry point is a mark that a developer places on one of a remote connector's tools. Once a tool carries the mark, Claude can list the connector's MCP App on the Artifacts page at claude.ai/artifacts. People open the app from that page directly, with no need to ask Claude for it, and they can pin it to the sidebar. The feature is meant for developers whose MCP App already renders in Claude, and it is subject to limits on organizations, connector types and users.